A command-line program might print a Claude API reply progressively and then pass the full message object to another step. Both needs fit in a single streamed call in the Anthropic TypeScript SDK. Start it with `anthropic.messages.stream()`, chain a handler for the `"text"` event to log each piece on arrival, keep the resulting object in a variable, and await its `finalMessage()` method for the accumulated message.

```typescript
const anthropic = new Anthropic();

const stream = anthropic.messages
  .stream({
    model: "claude-opus-5-6",
    max_tokens: 1024,
    messages: [{ role: "user", content: "Write a short poem about snow." }]
  })
  .on("text", (text) => {
    console.log(text);
  });

const message = await stream.finalMessage();
console.log(message.content);
```